A pet-adoption site writes animal bios with a Claude model deployed through Azure. Its lone developer leaves for a long sabbatical soon and wants to know whether that model will outlast the absence. He is unsure whether Anthropic's schedule even covers Azure.

It does. The dates on Anthropic's Model deprecations page apply to Claude in Microsoft Foundry, and that page defines lifecycle terms such as Deprecated and Retired. One exception needs checking: where Foundry has its own date for a model, Deprecation history gives that date.

The check therefore has two parts. Find the model on Model deprecations, then look in Deprecation history for a Foundry-specific date. If the deployment has a custom name, identify the model behind it first. Among Foundry's listed models, Claude Opus 4.5 (`claude-opus-4-5`) is the one marked deprecated.